**A pairing session on a Rust recipe bot**

Ines and Tom were looking at a small program that calls `claude-opus-5-6` through the Claude API Rust SDK (the beta `anthropic` crate), with a long cookbook as its system prompt.

**Tom:** I want the cookbook cached. How will I know a request read from the cache?

**Ines:** Mark the text block, pass it to `system` inside an array, and print the usage field that counts tokens read from cache.

```rust
use anthropic::types::messages::{CacheControl, StopReason, TextBlockParam};

let system = TextBlockParam::new(cookbook).cache_control(CacheControl::ephemeral());
let message = client.messages().create(params.system([system])).await?;
println!("Read from cache: {:?}", message.usage.cache_read_input_tokens);

match message.stop_reason {
    Some(StopReason::Refusal) => eprintln!("Refused: {:?}", message.stop_details),
    Some(StopReason::MaxTokens) => eprintln!("Cut off: raise max_tokens"),
    _ => println!("{}", message.text()),
}
```

**Tom:** Why not print `message.text()` straight away?

**Ines:** Because `stop_reason` tells you why generation ended. `Some(StopReason::MaxTokens)` means the reply was cut off, and you fix that by raising `max_tokens`, the third argument you gave `MessageCreateParams::new`.

**Tom:** And the arm above it?

**Ines:** That one catches a refusal. When the reason is `Some(StopReason::Refusal)`, look at `message.stop_details`. With those two cases handled first, the `_` arm prints the text.

**Tom:** Next week I'll loop over `message.content` and match on `ContentBlock`. If I name every variant, can I drop the wildcard?

**Ines:** No. The API can add variants to `ContentBlock`, so every match on it keeps a final arm like `_ => {}`.